# Worked example: vetting a new MCP server and recording it in the Inspector catalog

A developer keeps named Model Context Protocol (MCP) servers in a catalog file for the MCP Inspector CLI, and her shell exports `MCP_CATALOG_PATH`. She begins by reading the catalog:

```bash
mcp-inspector --cli --method servers/list
mcp-inspector --cli --method servers/show --server myserver
```

Neither command has an ad-hoc target or a `--config` file, which is the condition for `MCP_CATALOG_PATH` to name the default catalog. `servers/list` reads the whole catalog and `servers/show` reads one entry. No server is contacted.

A colleague sends the URL of a Server Card that a new server publishes. Before connecting, she checks how the card is hosted:

```bash
mcp-inspector --cli "$CARD_URL" --method server-card/check
```

`server-card/check` also works without a connection, and its target could equally be an AI Catalog URL or a domain.

Next she connects through the card. `--server-card <url>` supplies the server's URL and headers, so she types neither:

```bash
mcp-inspector --cli --server-card "$CARD_URL" --method initialize
```

As a connect-only probe, `initialize` needs no companion flags. It shows her the `serverInfo`, `protocolVersion`, `capabilities` and `instructions` of the server.

To keep the server, she uses `servers/add`, which takes `--server` for the entry together with a positional target or `--server-url`. Later changes go through `servers/edit` (`--server` plus what to change) or `servers/remove` (`--server`). All three write the catalog without connecting. Meanwhile, her exported variable does not get in the way of one-off commands such as `mcp-inspector --cli node build/index.js --method tools/list`.